`x-ratelimit-limit-requests` is an OpenAI response header that the Claude API's OpenAI SDK compatibility layer does not return. That layer lets an official OpenAI SDK send requests to Claude models. The request limit is still reported, but in a header named `x-ratelimit-requests`. Code that reads headers directly and expects OpenAI's name needs to switch to `x-ratelimit-requests`, which is the same name without the `limit-` part.